**Where the Zoom plugin covers pagination, token and webhook problems**

A broken Zoom REST API integration may be failing on paged results, on expired tokens or missing scopes, or on webhook handling. Guidance on those three areas sits in one file of the Zoom plugin for Claude, found under `partner-built/zoom-plugin` in the anthropics/knowledge-work-plugins repository on GitHub. HTTP codes and Zoom error codes are left to a companion file, `common-errors.md`, and readers are also directed to `token-scope-playbook.md`. The file that gathers the three topics is `common-issues.md`.